Up to seven completed documents feed the final project plan in the Bio-Research plugin's scientific-problem-selection skill. Skill 1 supplies a Problem Ideation Document, Skill 2 a Risk Assessment Matrix, Skill 3 an Impact Assessment Document, Skill 4 a Parameter Strategy Document, Skill 5 a Decision Tree Map and Skill 6 an Adversity Playbook. Skill 7 adds a Problem Inversion Analysis if applicable. Collecting these is the first phase of Skill 8, Integration and Synthesis.